For a person reading about why the Claude Messages API refused a request, the response can include a description in plain words. That text lives in the `explanation` field of `stop_details`, the object with structured information about why output stopped. Matching on its exact wording is unreliable, because the text carries no stability guarantee. It can also be absent: for a refusal category with no available explanation, the field is `null`.